Async/await is always to be used for network requests and I/O operations, says the Python MCP Server Implementation Guide in Anthropic's mcp-builder skill. It contrasts two versions of `fetch_data`. The good one is an `async def` function that awaits a call on `httpx.AsyncClient`. The bad one calls `requests.get` synchronously, which blocks.

```python
# Good: Async network request
async def fetch_data(resource_id: str) -> dict:
    async with httpx.AsyncClient() as client:
        response = await client.get(f"{API_URL}/resource/{resource_id}")
        response.raise_for_status()
        return response.json()

# Bad: Synchronous request
def fetch_data(resource_id: str) -> dict:
    response = requests.get(f"{API_URL}/resource/{resource_id}")  # Blocks
    return response.json()
```